For creating and accessing scientific illustrations with Claude, the Claude Marketplace on claude.com lists a plugin whose stated purpose covers both tasks. That plugin is BioRender, which the marketplace presents as an MCP (Model Context Protocol) server. Someone looking for a scientific-illustration option among the marketplace's plugins will find it under the name BioRender, on a page that offers an "Add to Claude" link.